**What's the minimum `ant` version and config for Claude Platform on AWS? I set `AWS_REGION` and nothing changed.**

You need `ant` 1.42.0 or later, and `ant apply` needs a newer release than that. `AWS_REGION` on its own doesn't select AWS, which explains your result. What switches the CLI to Claude Platform on AWS is the workspace ID, the `--aws-region` flag or an AWS API key. Supply the region and workspace ID together, as variables or as flags:

```sh
export AWS_REGION=<region>
export ANTHROPIC_AWS_WORKSPACE_ID=<workspace-id>

# or per command
ant --aws-region <region> --aws-workspace-id <workspace-id> models list
```

One command is an exception: `ant beta:worker` doesn't read these settings. Confirm with `ant auth status` that AWS is the active credential.